A user pastes a link to a product changelog and asks what the page says right now. Answering calls for the live content at that exact address to be retrieved, read, and placed in Claude's context (the material Claude works from when it responds). Claude Platform provides a tool that does this for specific URLs in Claude API requests: the web fetch tool. The site's publisher might keep any parameters that were passed in the fetched URL.